Moving a user from one meeting to another in the Zoom Meeting SDK for Web starts with a call to `ZoomMtg.leaveMeeting({})`, followed by the join for the new meeting. While the user remains in a different SDK meeting instance, the new join does not go through. The partner-built Zoom plugin in anthropics/knowledge-work-plugins documents this in its troubleshooting guide as Error 3005, which carries the message "Another meeting running".